The Video Management reference in the partner-built Zoom plugin for Claude counts 25 endpoint operations for the Zoom Video Management API, spread over 11 path templates and grouped under 5 tags. An operation is one HTTP method on one path, and a tag is a heading that groups related operations. Channels has 6 operations, files has 1, Permissions has 4, and Playlists and Videos have 7 each.